A head of product is deciding whether the agent in her app should carry Anthropic's model name, carry her company's own name, or serve only employees. Claude Managed Agents can be implemented in all three ways: as Claude-branded agents in the product, as an unbranded engine behind a team's own agent, or as internal agents. Notion chose the Claude-branded route. Product manager Eric Liu explained that Notion's vision is to be the command center for agents, where teams use their favorite agent natively, and that for a collaboration product, using an agent in the product is the core user journey. He added, "The benefit of bringing in Claude is people trust the intelligence of the model and the experience." Those are Notion's reasons, which she can compare with her own product's goals.